A subtitle-translation company streams Claude's output from services in five languages and wants each one to record errors that the Claude API reports after streaming has begun. These are error events in a stream, and each SDK surfaces them its own way. Go checks the stream's error:

```go
var apierr *anthropic.Error
if errors.As(stream.Err(), &apierr) {
    // error event in the stream
}
```

Java catches `SseException`, and Rust matches `StreamError::Event(error)`. PHP catches `APIStatusException` and Ruby rescues `APIStatusError`; those two classes also catch every ordinary error response. A handler for one status, such as 429, never matches an error event, because the event's HTTP status is the stream's 200 or is missing.